`accepted_chunk_ids` and `rejection_reasons` are the two arrays in the 202 response to `POST /v1/proposals` on NVIDIA OpenShell's policy API (v0.1.2). The first holds one ID per operation that the gateway accepted, the second one entry per operation that it refused at submit time. Together they account for every operation sent. Refusals of this kind happen before any human review, and the Policy Advisor guide tells the agent to fix and resubmit those operations before waiting on the rest.